Several consultants at Andre's firm belong to more than one Claude organization, and they keep using Claude's browser extension with the wrong one on their work laptops. Andre, the desktop administrator, has tried reminders in the team chat with little effect.

Claude in Chrome is the browser extension that allows Claude to read, click, and navigate websites for a user. To limit which organization the extension can be used with, admins deploy a Chrome enterprise policy named `forceLoginOrgUUID`.

This policy does a different job from the other admin controls on Team and Enterprise plans. The **Enable for your team** toggle in Organization settings > Claude in Chrome decides whether the extension is available to the organization, and the allowlist and blocklist decide which websites Claude can access. Andre's problem is about which organization the extension works with, so `forceLoginOrgUUID` is the control he deploys.